After a reorganization at a regional bank, analysts drag their standalone Claude chats into new claude.ai projects and change the labels on others. The developer who maintains the bank's historical spending charts wonders whether last quarter's bars are about to shift.

For the most part, they stay put. In a Usage and Cost Analytics API report with chat and session tags, grouped by `tags.claude_apps[cost_code]` or another tag key, earlier usage keeps the tag value it had. Changing the tag later doesn't rewrite it, and neither does moving a chat or a Claude Code or Cowork session into or out of a project.

One exception exists: some older usage doesn't follow this rule after a move. Since the analysts are moving chats, the developer allows for that case in the oldest figures. These reports are in beta for eligible Claude Enterprise organizations.